Restricting which sites Claude's web tools touch from a Swift app is done with a domain filter that takes one of two forms: an allow list, `.allowing([...])`, or a block list, `.blocking([...])`. Claude for Foundation Models (beta) accepts this filter as `domains` on the `.webSearch` and `.webFetch` server tools. To cap the number of uses, those same two tools accept `maxUses`. Neither setting is required.